# Worked example: Widget-A or Widget-E?

The Claude Cookbook notebook "Giving Claude a zoom tool for reading fine image detail" (November 22, 2025) builds a tool that cuts a requested region out of the full-resolution original image and hands it back to Claude magnified. It demonstrates the tool on a chart that it draws itself.

The notebook starts with this Python setup, and the kernel may have to be restarted after the install:

```python
%pip install -q anthropic pillow matplotlib

from anthropic import Anthropic
from PIL import Image as PILImage

client = Anthropic()
MODEL = "claude-fable-5"
```

**The problem.** The chart shows monthly production for six product lines. The question is whether Widget-A or Widget-E is higher at month 48. There the two lines are about 26 units apart, which is roughly 8 pixels, and a real crossing sits next to that point.

**Without the tool.** The model answered Widget-A with confidence, usually describing the nearby crossing as though it had already happened. It was wrong in 36 of 40 recorded attempts (90%).

**With the tool.** The question and the chart travel in one user message. Claude perceives the chart in 28-by-28-pixel patches, finds the gap too small to read, and calls the zoom tool. The application returns the enlarged crop, and this exchange goes on until Claude answers. In the recorded runs the model closed in on the crossing with tighter and tighter crops, read the order of the lines from the magnified view, and answered Widget-E. It was correct in all 40 of 40 attempts (100%).